A translation-review tool receives Claude's request to read `menu.txt`, and its developer expects the platform to fetch the file. Nothing arrives.

With the Claude API's text editor tool, the application reads the file after a `view` command. It then sends a new Messages API request with the same `tools`, the original user message, the assistant turn holding the `tool_use` block (Claude's request), and a `user` message with a `tool_result` block. The `tool_use_id` repeats the request's `id`, and `content` holds the file's text. In the Python SDK with `claude-opus-5-6`:

```python
client = anthropic.Anthropic()

response = client.messages.create(
    model="claude-opus-5-6",
    max_tokens=1024,
    tools=[{"type": "text_editor_20250728", "name": "str_replace_based_edit_tool"}],
    messages=[
        {"role": "user", "content": "Check menu.txt for errors."},
        {"role": "assistant", "content": [{
            "type": "tool_use",
            "id": "toolu_01AbCdEfGhIjKlMnOpQrStU",
            "name": "str_replace_based_edit_tool",
            "input": {"command": "view", "path": "menu.txt"},
        }]},
        {"role": "user", "content": [{
            "type": "tool_result",
            "tool_use_id": "toolu_01AbCdEfGhIjKlMnOpQrStU",
            "content": "1: Soupe du jour",
        }]},
    ],
)
```